# Code review: a cleanup script for external keys on Claude Platform on AWS

A teammate submitted a bash script that calls the Claude API's beta Delete External Key endpoint, which deletes an external key config, through Claude Platform on AWS:

```bash
body=$(curl https://aws-external-anthropic.$AWS_REGION.api.aws/v1/organizations/external_keys/$EXTERNAL_KEY_ID \
    -X DELETE \
    -H 'anthropic-version: 2026-10-21' \
    --aws-sigv4 "aws:amz:$AWS_REGION:aws-external-anthropic" \
    --user "$AWS_ACCESS_KEY_ID:$AWS_SECRET_ACCESS_KEY" \
    -H "x-amz-security-token: $AWS_SESSION_TOKEN" \
    -H "anthropic-workspace-id: $ANTHROPIC_AWS_WORKSPACE_ID")
echo "Deleted $(echo "$body" | jq -r '.id')"
```

**The request is correct.** It targets the regional `aws-external-anthropic` host, uses SigV4 signing with the access key and secret, passes the session token in `x-amz-security-token`, and names the workspace in `anthropic-workspace-id`.

**Comment 1: stop reading `id`.** That response field is deprecated. Its replacement is `external_key_id`, and because `id` always has the same value, switching changes nothing in the output.

**Comment 2: check for success before printing "Deleted".** A completed delete returns HTTP 200 with `type` equal to `"external_key_deleted"` and `external_key_id` holding the deleted key's ID, such as `ekey_01AbCdEfGhIjKlMnOpQrStUv`. The script never tests for this.

**Comment 3: surface the error code.** Endpoint-specific codes live at `error.details.error_code` in the body. One example is `sandbox_egress_restricted`, which arrives with HTTP status 403. The general HTTP errors are possible here too, as on any method, so print the full body as well.

Suggested replacement for the last line:

```bash
if [ "$(echo "$body" | jq -r '.type')" = "external_key_deleted" ]; then
  echo "Deleted $(echo "$body" | jq -r '.external_key_id')"
else
  echo "Failed: $(echo "$body" | jq -r '.error.details.error_code')"
  echo "$body"
fi
```